A task ID (`taskId`) identifies an asynchronous task in the Tasks extension of the Model Context Protocol (MCP). SEP-2663 (created 2026-04-27) allows a server to give the ID a second role: the server MAY use task IDs as bearer tokens for its stored state. A firm requirement accompanies that permission. Servers MUST generate task IDs with sufficient entropy that a third party can neither enumerate nor guess them.